Dana administers Claude for a company on an Enterprise plan. Staff already tag their files with Microsoft Purview sensitivity labels, and so far she has relied on reminder emails asking people to keep Claude away from decks that carry certain tags.

Claude offers a control that replaces those reminders: an organization can block Microsoft Purview sensitivity labels in Claude. The feature is available on Enterprise plans, so Dana's company qualifies. Once blocking is on, Claude for PowerPoint, the add-in that brings Claude into PowerPoint, behaves differently in two places. It does not work with a presentation whose label is blocked. It also does not upload an attached file that carries a blocked label, which covers the case where an employee attaches a tagged file to a conversation instead of opening it as the deck.